`claude_artifact_sharing_updated` is the Claude Compliance API activity type for an update to an artifact's sharing settings. Changes to who can access an artifact are recorded under it, separately from `claude_artifact_published`, which covers new versions and saves. A third type, `claude_artifact_viewed`, records that an artifact was viewed. All three are valid values of `activity_types[]` on `GET /v1/compliance/activities`.